A brand protection manager forwards a memo about a copycat logo to her supervising attorney and wonders what its opening lines are meant to signal. The memo came from the infringement-triage skill in Anthropic's ip-legal plugin (claude-for-legal repository), which uses one template in all modes. It begins with the work-product header taken from `## Outputs` in `~/.claude/plugins/config/claude-for-legal/ip-legal/CLAUDE.md`, followed by the title and, after a disclaimer, a result line:

```markdown
[WORK-PRODUCT HEADER]

# Infringement Triage — [Trademark | Copyright | Patent | Trade Secret] (NOT A FINDING)

**Triage result:** [GREEN / YELLOW / RED — one sentence why]
```

The title names the right at issue and states that the memo is not a finding. The result is GREEN, YELLOW or RED with one sentence of reasoning, and a conclusion still requires an attorney's judgment.